**True or false: five claims about files and Claude API citations**

The citations feature of the Claude API returns the passages that support Claude's answers about supplied documents. Each claim below concerns what those documents can be.

**"Citations handle a long list of document types." False.** There are three: plain text, PDF and custom content. Plain text is cited by character index, PDF by page number, and custom content by block index. The first two are chunked into sentences, while custom content gets no additional chunking.

**"A Word report can go straight into a `document` block." False.** The block doesn't support formats such as .docx and .xlsx. The remedy is to convert the file to plain text and include that content directly in the message.

**"A Markdown or CSV file can be uploaded without conversion." True.** Files such as .md and .csv are plain text to begin with, and they can be uploaded when the content type is set explicitly to `text/plain`.

**"An online PDF must be downloaded and encoded first." False.** A `url` source points the API at the PDF's address, with no embedding or upload:

```json
{
  "type": "document",
  "source": {
    "type": "url",
    "url": "https://assets.anthropic.com/m/1cd9d098ac3e6467/original/Claude-3-Model-Card-October-Addendum.pdf"
  },
  "citations": { "enabled": true }
}
```

**"Any PDF that a person can read can be cited." False.** PDF citations depend on text that the API extracts, splits into sentences, and locates by page numbers starting at 1. A person can read a scanned page, but Claude can't cite images, so a scan with no extractable text is not citable.